So that privilege is not waived by accident, markers for it go on conservatively. To show a reviewing lawyer which citations came from a research tool and which require a check, each one carries a tag for its origin. Filing, sending or executing anything consequential waits until the user explicitly confirms it. These are the guardrails that the README claims for `ip-legal`, the IP Counsel Plugin published in Anthropic's claude-for-legal GitHub repository.